**Approval does not execute a custom tool**

Approving a custom tool call in a Claude Managed Agents session (beta) leaves work for your code: you still execute the tool in your system and report its output. The full sequence applies when the call's `evaluated_permission` is `ask`. First comes the approval, which uses `user.tool_confirmation`, exactly as for any other tool call. The output then goes back in a `user.custom_tool_result` event. This Python snippet shows that last step, with `output` holding the tool's text and `event` being the `agent.custom_tool_use` event:

```python
client.beta.sessions.events.send(
    session.id,
    events=[
        {
            "type": "user.custom_tool_result",
            "custom_tool_use_id": event.id,
            "content": [{"type": "text", "text": output}],
        },
    ],
)
```